**Plugin shows as enabled but its hooks don't run (Claude Code)**

If a plugin's hooks never fire in Claude Code even though `/plugin` marks it enabled, check whether a second enabled plugin from a different marketplace declares an identical `name` in its manifest. With both installed and switched on, Claude Code reports the pair as enabled and drops the hooks belonging to one of them. The cause is a shared manifest name across marketplaces.